Leila's configuration for an event-planning agent is complete, and she now wants to send it a request and read what comes back. The Claude Agent SDK for Python does this with `ClaudeSDKClient`, used as an async context manager.

```python
from claude_agent_sdk import ClaudeSDKClient, ClaudeAgentOptions

options = ClaudeAgentOptions(model="claude-sonnet-4-6")

async with ClaudeSDKClient(options=options) as client:
    await client.query("Draft a schedule for the team offsite")
    async for message in client.receive_response():
        # handle AssistantMessage, UserMessage, ResultMessage
        ...
```

There are three steps. `async with` opens the client using her `ClaudeAgentOptions`. `await client.query(...)` sends the prompt to the main agent. The reply is then read by iterating over `client.receive_response()` with `async for`. Inside that loop, Leila's code handles three kinds of objects: `AssistantMessage`, `UserMessage` and `ResultMessage`.